**Old script using `claude-instant-1.2` gets a 404. Why?**

*I'm new to the Claude API and copied a tutorial script. My request comes back with `not_found_error`. Did I mistype the model name?*

The spelling is fine, but that model no longer exists as a callable option. Anthropic retired the three Claude Instant IDs, `claude-instant-1.0`, `claude-instant-1.1` and `claude-instant-1.2`, on November 6, 2024. Retirement is the final stage of a Claude model's lifecycle: the model becomes unavailable and every request to it fails. On the Claude API, the Messages API reports that failure as the 404 `not_found_error` you are seeing. Dropping back to 1.1 or 1.0 fails in the same way, so change the ID in the script to the recommended replacement, `claude-haiku-4-5-20251001`.